**Reading the log: two failed Compliance API calls from one linked organization**

The log comes from a Claude Console organization that is linked under a Claude Enterprise parent. It has Enterprise Frontier Safeguards (EFS), and the parent's own Compliance API is off. A script tried to list users with two different keys.

*Entry one: 403, key prefix `sk-ant-admin01-`.* This is a Console Admin API key, which can't carry the scopes that endpoints for users, groups, roles, chats, files and projects need. Scope failures name both sides of the mismatch, in this format:

```json
{
  "error": {
    "type": "permission_error",
    "message": "Missing required scopes. Got: ['read:compliance_activities'] Needed one of: ['read:compliance_user_data', 'read:org_audit']"
  }
}
```

`Got` lists the scopes on the key, and `Needed one of` lists the scopes that the endpoint accepts. The delete endpoints write `Needed: [...]` instead.

*Entry two: 400, key prefix `sk-ant-api01-`.* That prefix marks an Enterprise Admin API key, which holds the scopes selected at its creation and is also called a Compliance Access Key when those are all Compliance API scopes. This key had the right scopes, so the error was "Compliance API not enabled". Adding scopes would change nothing.

*What would have worked.* While the parent's Compliance API is off, this organization can use only the following, and only with a credential restricted to the organization:

- `GET /v1/compliance/activities` (Activity Feed, including Access Transparency events)
- the endpoints under `/v1/compliance/transparency_log/`
- the endpoints under `/v1/compliance/review/cases` and `/v1/compliance/review/notices` (Safety Cases and Safety Notices)
- `GET /v1/compliance/review/items/{item_id}` (flagged messages)

Listing users is outside that set, so neither key could succeed.